**Q: In a Claude Code mod test, can I control what my `ui.render` hook gets back from `next(e)`?**

A: Yes. Register a stub (a hook that answers in Claude Code's place) that returns an element as plain data:

```typescript
on('ui.render', () => ({ type: 'Text', props: {}, children: ['drawn by Claude Code'] }))
```

The element stands for what Claude Code would draw at the site being rendered. Where the site can draw that element, `ui.find({ type: 'Text' })` returns it when your hook returned `next(e)`.

The band site has an extra condition. On Claude Code v2.1.323 or later, pass your mod's name as the second argument to `on`, or the stub doesn't answer your `next(e)`:

```typescript
on('ui.render', { plugin: 'my-mod' }, () => ({ type: 'Text', props: {}, children: ['drawn by Claude Code'] }))
```